$0.95, $0.92, and $0.75 USD per session were the results when Anthropic moved the same two changes (low effort to default effort, plus one added tool) to different moments of a long issue-triage session, with accuracy within run-to-run noise. The first figure is mid-session. The second is the request that triggers compaction, which saves little because the full conversation is still present and gets rewritten to the Claude prompt cache. The lowest is the first request after the compaction. The earlier model tested has no prefix check; models with one can reject a `tools` edit there.